`mcp-server-dev` is a plugin of skills for designing and building MCP servers that work seamlessly with Claude. It lives at `plugins/mcp-server-dev` in Anthropic's GitHub repository `anthropics/claude-plugins-official`. That repository's `plugins` folder holds internal plugins that Anthropic develops and maintains, and the repository also hosts the `claude-plugins-official` marketplace for Claude Code.